Every Monday, a head of enterprise support is asked what broke for large customers last week, what is fixed, and which reports share a cause. The answers are spread across many chat channels.

Steph Soderborg of Anthropic's product strategy and operations team wanted the same picture and used Claude Tag, Anthropic's product for working with Claude in Slack. Per Anthropic's August 28, 2026 article, she told Claude to read all Slack channels covering incident, escalation, support, and product-feedback. Roughly 50 minutes later it posted a write-up organized by product area, with 23 open issues and 14 resolved ones, condensed from about 120 raw findings. Every issue carried a summary and a link to its source thread. She then asked Claude to check its work, and it surfaced 15 more issues.